Adding a person to one Claude Enterprise group through the Admin API may succeed while the same change on another group returns 400. Ownership can explain the difference. A group made in claude.ai organization settings or through the API works with all group endpoints. A group provisioned by the identity provider belongs to that provider and is read-only here: no rename, no delete, no membership change. The `source_type` field separates them, with `"direct"` for the first kind and `"scim"` for the second.